An accountant's invoice-matching agent on the Claude API is told to "narrate each comparison before making it." Its developer counted narration phrases across saved transcripts, subtracted the occurrences inside the prompt itself, and got almost nothing. He pencils in a saving from deleting the rule.

That saving will not appear. His count is an engagement census, a tally of the artifacts an instruction demands. A corrected result near zero means the model is ignoring the text. An ignored instruction triggers no actions, so it is dead weight, and it is nearly free while it is cached. Deleting it will not cut cost.

He should confirm the caching condition by checking that `cache_read_input_tokens` is nonzero in responses. The search for savings then moves to instructions with high corrected counts, especially any that trigger redundant lookups or tool calls.